`terraform destroy` has lasting effects on two resource types in the Anthropic Terraform provider (beta). Destroying an `anthropic_skill` deletes every version of that skill. Destroying an `anthropic_workspace` archives the workspace for good and ends its API keys. The plan should be shown to the user first, and the destroy run only once they agree.